`preferences.example.md`, the example preferences file for the daily-brief quickstart in anthropics/claude-quickstarts, is divided into nine sections under the title "Daily brief preferences". They configure a Claude Managed Agents agent that posts a weekday brief to Slack, and they appear in this order:

```markdown
## Reader
## Destination
## Sources
## Length
## Mentions
## Retired topics
## Exclusions
## Temporary rules
## Stop condition
```

In the template, Retired topics reads "None yet." and Temporary rules reads "None." followed by a note on format.